Before scheduling the move forward again, the lead of a museum audio-guide scripting tool asks what will happen to everyone's files. Her deployment of self-hosted Claude Managed Agents runs on Docker Compose and has been on 0.16.x since a rollback. That release doesn't mount session volumes, the on-disk storage behind each session's `/workspace` directory.

The upgrade sorts sessions into two groups.

Sessions that were archived, deleted, or lost in a database restore have their volumes deleted by the upgrade, even with idle cleanup off. She must copy those volumes before upgrading if she wants the scripts in them.

All other sessions get their files back. The upgrade returns them to `/workspace` as they were before the rollback.

Her preparation is therefore to list the archived, deleted, and restore-lost sessions, copy their volumes from disk, and upgrade afterward.